Hana runs brand operations at a retailer. Some unfinished seasonal style kits sit on the old design site, and she doesn't want them showing up for the whole company when the owner migrates everything.

What matters is the Organization-wide sharing setting at the moment "Move everything" carries work from standalone Claude Design to Claude. If it's off, work arrives shared only with its owner and the people added by name. If it's on, a published design system that isn't private can arrive shared with everyone in the organization.

To see which kits are affected, Hana opens the Design systems tab in standalone Claude Design, switches to list view, and checks the Published column. Turning off "Published" before the move keeps one from being shared with everyone; the organization's default should stay published. Organizations with the HIPAA-ready configuration follow different sharing rules.